**Q: I'm drawing a sequence diagram for Claude Managed Agents workflow runs. What are the steps, and is the last one guaranteed?**

For this beta feature, the order is:

1. The agent that the session runs writes a workflow (a program that runs many agents) and starts a run.
2. The server executes the workflow in the background.
3. The program hands results on between agents and between phases, the named stages of the run.
4. Once the run ends, the session's agent gets a turn to read what the run did, and it can then answer you or start another run.

Mark step 4 as conditional. In some cases that turn comes later, and in others it never comes.